`GET /v1/organizations/me` is the one endpoint of Anthropic's Admin API that accepts a workspace-scoped API key; the other organization management endpoints do not. The restriction also runs in the opposite direction. An Admin API key (`sk-ant-admin...`) cannot call the Messages API, which sends messages to Claude, and neither can an OAuth token whose only scope is `org:admin`.